**Quick sanity check before I deploy: a self-hosted sandbox worker needs `environments.processWork` and nothing else, correct? This is Claude Models on Google Cloud (Anthropic managed).**

That permission isn't sufficient. It lets the worker poll for work and acknowledge, heartbeat, stop and update work items, but running a session calls for more Google Cloud IAM permissions. Examples include:

- `sessions.get`, for reading the session and its events
- `sessions.update`, for sending tool results
- `skills.get`, for downloading the agent's skills

Treat those three as examples, not as a complete list. Both `roles/claude.user` and `roles/claude.admin` include every permission that a self-hosted sandbox worker needs, so granting either one on the Google Cloud project covers it. `roles/claude.viewer` falls short, since it lacks `environments.processWork` and `sessions.update`.